A developer on a travel-booking app needs Anthropic to verify a linked cloud account again, because the team set up Claude Models on Google Cloud (Anthropic managed) after linking its Google Cloud project. She isn't sure where to trigger that.

The action is called a refresh. In Anthropic's Verification Portal, go to the **Linked accounts** page, open the account, and click **Refresh**. This verifies the account again and links its new Claude Platform organization to yours, a link you can't undo yourself, so check for reasons to wait first.

Not every account shows the button. It appears only for an AWS account or Google Cloud project that was linked with the "Link a cloud account" setup steps. An Azure subscription doesn't have it, and neither does an account that was linked some other way.